**The `cwd` relevance signal**

`cwd` is a field of `relevance.signals` in a Claude Code plugin's `marketplace.json` entry, one of the matchers that decide when Claude Code suggests the plugin. Its value is an array of glob patterns, and each is matched against the session's working directory. The limit is 10 patterns of 256 characters each; exceeding it invalidates the whole plugin entry. The following example targets sessions running in an `infra` directory:

```json
"relevance": { "signals": { "cwd": ["infra/**"] } }
```